# Glossary for responding to a leaked MCP tunnel credential in Claude Enterprise

**Connect token.** The credential that a cluster or host uses to connect to the tunnel. Anyone who copies one could take requests intended for your MCP servers, so a leak is answered by revoking it, checking the tunnel for changes, and deploying new connect tokens.

**Setup token.** A credential whose holder can add or revoke a certificate authority (CA) on the tunnel for as long as the token is unrevoked. Revoking it doesn't undo an addition: a CA added with it remains active, which is why the certificates are checked afterward.

**Owner.** A person with the Owner or Primary Owner role. The Owner opens the tunnel's page from **Organization settings > Tunnels** in claude.ai, revokes the leaked token, and compares the tunnel's certificates and tokens with what should be there.

**Engineer.** The person who runs the tunnel stack. The engineer lists the CAs that should be present and performs every step that isn't assigned to the Owner.

**Revoked CA.** A CA that has been revoked on the tunnel. Requests fail at once on any install that still uses it, and they keep failing until an Owner adds it again or the engineer replaces it. If the CA's key could be exposed, it is never added again.

**Install name.** Helm commands assume `values.yaml` and the name `mcp-tunnel`. An install under another name substitutes that name in each step and command, including those on linked pages. When CA fingerprints are printed, each Helm install uses its own name and cluster context.

**Deployment directory.** Where Docker Compose commands run. Each Compose install prints its CA fingerprint from its own directory.